**So we're wiring together a couple of Zoom products in one app, and I can already tell it's going to be hard to follow one interaction across them. What does the Zoom plugin for Claude recommend for keeping track?**

Two items in the `general` skill's preflight runbook address this, under "Confirm Event/State Handling." When you combine multiple Zoom products, keep the use-case assumptions explicit. For traceability, store the cross-system identifiers, which the runbook lists as meeting, session, call and engagement IDs. The runbook is `skills/general/RUNBOOK.md` in the partner-built Zoom plugin in Anthropic's knowledge-work-plugins repository, and it is meant to be used before troubleshooting multi-product integrations like yours.